**Q: We're about to point a Claude API coding agent at code we didn't write and don't trust. I figured bash and the text editor run in Anthropic's sandbox, so we're covered. Right?**

That assumption is mistaken. The text editor tool and the bash tool are both client-executed: your application runs them, and so your application controls which files and commands are accessible. The tool that runs server-side with no client sandbox to manage is code execution, which is a different tool.

For an agent that operates on untrusted code, pair the editor and bash with two controls. Constrain the working directory to limit which files the agent can reach, and use a command allowlist so that only the commands you have approved, such as your test and build commands, get run.